A with-and-without test for adaptive thinking on Claude Platform sends the same requests twice, once under the current settings and once under the proposed change, such as a different effort level or prompt. Adaptive thinking means Claude determines per request whether and how much to reason. The comparison covers four measures: answer quality, latency, output tokens, and how often Claude thinks.